**What exactly gets hashed for the Inference hooks signature, and why can the header contain spaces?**

Each signature is an HMAC-SHA256 over `{webhook-id}.{webhook-timestamp}.{raw body bytes}`: the two header values and the request body, joined with dots. In Inference hooks, which only Claude Enterprise organizations can use, the `webhook-signature` header carries one or more values in the form `v1,<base64>`, and spaces separate them.

Your AI security server should split the header on spaces, compare each value against the one it computed using a constant-time comparison, and accept the request if any value matches.

Compute the HMAC over the body exactly as it arrived, before any JSON parsing or re-encoding. If your web framework parses JSON for you, get the raw bytes from it instead.